**Q: If the records never say how many bad parts turned up, I assume the claude-for-manufacturing NCR leaves the count empty instead of guessing. Is that right?**

That is right. Under the plugin's contract for the nonconformance report (NCR), `qty_found` is a required field typed as number or null. It is null when the underlying record does not say how many parts were found, and a number is never filled in. A null count brings a second obligation: `qty_found_reason` becomes required and has to say what the record holds instead. The contract's example reads, "NCR-2026-0141 records no count; its only figure is one measurement in free text".